**Timeline: adopting the On-Call Kit**

Anthropic's On-Call Kit (anthropics/oncall-kit), an unmaintained reference implementation for running Claude in a Slack incident channel, is set up in five gated phases. At a gate, Claude delivers the phase's output and waits for human sign-off.

**Phase 0, Discover.** Claude lists the channel's connections and probes read access on each one. The output is `STACK.md`, which maps capabilities such as metrics to real tools, and a human confirms that map.

**Phase 1, Mine.** Playbooks are drafted from past incidents, and a human reviews them.

**Phase 2, Interview.** For about 15 minutes, a human answers what cannot be mined: paging thresholds (with suggestions from alert history), severity norms, routing, deploy windows, escalation owners, escalation timeout and fallback, and alert-rule install mode. The human then signs off the completed `ONCALL.md`.

**Phase 3, Validate.** Held-back incidents are replayed and graded.

**Phase 4, Install.** This is the first point at which anything activates. The phase checks that the channel can actually read the repo. Claude then hands over each routine, a standing scheduled or triggered task, as a short ready-to-paste message with real channel and tool names. A human pastes them into Slack one at a time, smallest scope first.

**Shadow mode.** Diagnoses go to a review channel until they prove reliable, and nothing pages anyone yet. The alert-watch routine stays in shadow until the evidence clears the bar. Two weeks triggers a mandatory review, not automatic graduation, and paging gets a separate go/no-go decision after that.

**After setup.** Three loops continue: per incident (triage → verify → log), weekly (handoff with on-call health, drift check, promotion PRs) and quarterly (replay re-validation, especially after infrastructure changes). The team reads the handoff, merges small PRs and keeps the judgment calls.